# Troubleshooting: `claude mcp add` is refused in Claude Code

**Symptom.** Adding a Model Context Protocol (MCP) server from the command line fails with a message that starts `Cannot add MCP server`. The remainder of the message identifies which organizational control is responsible.

**`Cannot add MCP server: enterprise MCP configuration is active and has exclusive control over MCP servers`**
A `managed-mcp.json` file is present on the machine. That file deploys a fixed set of servers chosen by an administrator. A user whose terminal session was open when the file took effect will have seen a notice beginning `Your organization now manages MCP servers on this computer`.

**`Cannot add MCP server "<name>": server is explicitly blocked by enterprise policy`**
The server is on a denylist, the `deniedMcpServers` setting. Getting it onto the allowlist won't help, because a denylist match wins.

**`Cannot add MCP server "<name>": not allowed by enterprise policy`**
An allowlist exists in `allowedMcpServers`, and this server isn't on it.

**`Cannot add MCP server: your organization's managed settings allow only MCP servers that plugins provide`**
The setting `strictPluginOnlyCustomization` is either `true` or includes `mcp` in its list. Users can't add servers through `~/.claude.json` or `.mcp.json` under this restriction.

**A related check.** Running `claude mcp list` can reveal one more control. On Claude Code v2.1.335 or later, the command shows `Your organization blocks MCP servers that run on this computer unless your admin allows them.` when the **Allow local MCP servers** switch is turned off in the Enterprise Admin Console.

When asking an administrator for help, quote the full message. The two messages that contain a server name concern that one server's place on a list, while the others point to a restriction on a whole category of servers.